**Q: Before a purchase order goes out, I can see both the normal sales rate and the seasonal one for each item, yes?**

Yes. The inventory-planner skill in Anthropic's Small Business plugin requires every seasonally adjusted line to show both numbers. Its sample line:

```
Compressor, 3-ton                SKU CMP-3T
  Current velocity   0.4/day (28d)
  Seasonal           1.9x — June ran 1.9x the spring rate last year
  Sizing at          0.76/day
  On hand            11 units, 14 days of cover at the seasonal rate
  Status             ORDER NOW
```

The line gives the unadjusted 28-day rate, the seasonal factor with its basis, the adjusted sizing rate, units on hand with days of cover at the seasonal rate, and a status. Placing the two rates together makes the adjustment reviewable, so an owner who finds 1.9x too high can object before the purchase order goes out.